**Worked example: three plain messages in a multi-segment QuickDesign video job**

Suppose Claude is following the QuickDesign skill, from the quickdesign plugin in anthropics/claude-plugins-community, to build a UGC video in several segments. Each segment uses a banana edit, an edited image that becomes the reference for a Seedance R2V (reference-to-video) render. The skill's `confirmation-rules.md` governs when Claude may use `AskUserQuestion`, the tool that presents a picker of 2-4 options. Three moments in this job call for ordinary text.

**A segment finishes.** Claude writes:

```
Seg 2 done, moving to Seg 3
```

Under the rules this is a mid-flight progress update. It tells the user where the job stands and involves no decision, so `AskUserQuestion` has no place here.

**An edit needs the user's eye.** Claude has rendered the next banana edit, shares its file path or public URL, and wants an unconstrained reaction: "does this banana look right?" The user may want to type specific feedback, so the rules send Claude to a normal prose pause. The skill finds nothing wrong with the picker's free-form `Other` field. Its objection is that what the user has to say is more nuanced than 4 buttons. The narrower question "Use this banana edit as the Seg 2 reference?" is a different case: the skill gives it a picker pattern whose options are to proceed, regenerate with tweaks or cancel the segment's edit.

**A simple yes or no comes up.** If Claude needs a yes/no answer and neither reply involves a meaningful tradeoff, the rules tell it to ask the question plainly without calling the tool.